`CreateZoomVideoSDKObj()` is the factory function that creates the SDK object in the Zoom Video SDK for Windows, which is used from C++. It takes no arguments and returns an `IZoomVideoSDK*`, a pointer to the SDK's main interface. Its counterpart, `DestroyZoomVideoSDKObj()`, destroys the SDK object, also takes no arguments, and returns `void`. Both functions are documented in the Windows API reference of the Zoom plugin in the anthropics/knowledge-work-plugins repository.

```cpp
// Create SDK object
IZoomVideoSDK* CreateZoomVideoSDKObj();

// Destroy SDK object
void DestroyZoomVideoSDKObj();
```